**Q: I'm reviewing a pull request that bumps `claude-sonnet-5-6` into our service and touches nothing else. Does any default silently shift under us?**

The effort default does. Claude Sonnet 5.5 used `high` when a request left effort unset. Claude Sonnet 5.6, released on December 21, 2026, defaults to `medium`. If your service never sets effort, this pull request moves every call from `high` to `medium` with no visible line in the diff.

For an app that relied on the `high` default, Anthropic's advice was to test several effort levels on Claude Sonnet 5.6 and then set one explicitly. Ask the author to do that. Thinking is also always on in Claude Sonnet 5.6, and the model has a migration checklist that should be finished before the merge.